**We've got a solid harness for our Claude agent. What's still likely to bite us in production?**

Anthropic's Applied AI team lists six challenges that remain even when a harness, the loop and scaffolding around the model, is in place. Hosting and scaling covers where the agent runs and what scales it as usage grows. Session management covers where history and progress live and whether a run can resume after an interruption. Filesystem management concerns the agent's workspace and what happens to it between runs. Execution isolation asks what the blast radius is if Claude's code is wrong. Credentials are about giving access to your systems without exposing proprietary information to generated code. Observability asks whether you can reconstruct every step when an agent working autonomously for an hour does something surprising.